**My understanding is that the pr-review-crew's multi-agent setup isn't much better than a single Opus session on known bugs, and it costs more. Do I have that right?**

Yes, for the known bugs. The authors of the pull request review crew in claude-quickstarts tested it on 98 pull requests with 73 known bugs. Their default setup, called Balanced, fixed 52.7 of them on average, against 50.0 for a single plain Opus session, which they describe as doing about as well. Balanced also cost more: $1.03 a pull request versus $0.70.

The gap showed up in real faults that weren't on the authors' list. The crew fixed 117.3 of those, while the plain Opus session fixed 88.0. Claude models graded that second category, whereas each project's own later tests judged the known bugs.